**Q: My app has many users, and I was going to build one set of dicts and lists, hand them to message threads, and tweak them per request. The SDK takes its own copy, right?**

It doesn't. A message thread (beta) in the Anthropic Python SDK, created with `client.beta.messages.thread(...)`, doesn't copy the objects you pass to it. If you edit one of them afterwards, the edit can reach later requests, and that includes automatic resumes, the follow-up requests that continue a turn that stopped early. With shared objects, a change made for one user could therefore show up in a request made for another. Give each user their own thread, and build fresh objects for each of those threads.